An owner with no connector set up still avoids an hour of sorting email and an hour of writing replies, which is why this case counts as a complete result rather than a lesser one. Only the digest's final line changes: it offers the drafted replies ready to copy into the owner's mail client, either as one file or one at a time. That judgment and that fallback belong to inbox-manager, a skill in Anthropic's Small Business plugin.